**Pairing session: a NextAuth.js v4 app rejects its Sign in with Claude token**

Two developers are adding Sign in with Claude, which is in beta, to a JavaScript app built on NextAuth.js v4. The library refuses the ID token.

**Mara:** What does the token's header say in `alg`? That field names the signing algorithm, and comparing it with what the library expects is the first check.

**Devin:** The header has `ES256`. Our provider expects RS256. I set that on purpose so Anthropic would sign with RS256.

**Mara:** A library setting can't do that. It changes only what NextAuth.js accepts. How Anthropic signs is decided solely by the app's **ID token signing algorithm** setting in the Claude Console.

**Devin:** Should we flip the Console setting to RS256, then?

**Mara:** There are three approaches, and you take the first that fits. If the library expects RS256 but can verify ES256, set it to ES256. If it can't verify ES256, switch the app to RS256. If no library selects the key for you, verify the signature yourself. We match the first case.

Devin edits the provider's `client` option:

```javascript
client: {
  id_token_signed_response_alg: "ES256",
},
```

**Devin:** Our other service uses `openid-client` v5. Does it need something similar?

**Mara:** It uses the same name and value. Set `id_token_signed_response_alg` to `ES256` there too, but put it in the client's metadata.